There is no need to sit and watch an inbox scan from start to finish. A user can begin an email cleanup, move to a different browser tab, and let the scanning carry on. This background behavior belongs to Claude in Chrome, Anthropic's extension for the Chrome browser, and it holds as long as Chrome itself remains open during the task.